**A `bash` command edited a file in the local copy of a `read_only` memory store on my self-hosted Claude Managed Agents sandbox. Does the worker revert it at the next sync?**

It won't revert it by itself. In self-hosted Claude Managed Agents (beta), the edited file stays as it is, and subsequent tool calls read the modified contents for as long as the worker is serving that session.

One event does replace it. If the same file receives a new version in the Anthropic-hosted store during that period, the worker's next sync overwrites the local file with the new version. The local edit never travels the other way, because the worker uploads nothing from a `read_only` store's directory.